# Questions and Answers: What Works Where in Claude Cowork

**Can I use scheduled tasks or connectors from my phone?**
Yes. For Claude Cowork tasks that run in the cloud, mobile and web match desktop on scheduled tasks, connectors, skills and plugins, projects, and previews of the files Claude creates. All three can also start, steer, and review tasks, and resume a conversation from another device.

**A banner says my task runs only on my computer. What now?**
That task stayed on the computer instead of running in the cloud, so the feature list above doesn't cover it. Keep working on it in Claude Desktop.

**Why does one artifact work on the web while another doesn't?**
The creation date decides it. An artifact made on August 19, 2026 or later works on web and mobile as well as desktop. One made before that date is a live artifact, the older kind, and desktop is the only place it works.

**How do I keep a one-off conversation out of Claude's memory?**
Before you start, open the **+** menu and turn off **Memory**. The conversation then neither draws on your memory nor adds anything to it.

**Claude won't create a file in my incognito chat. Is something broken?**
No. If you have the unified Claude experience, in which chat and Cowork are combined, Claude can't create files or run code in incognito chats. A task that needs a spreadsheet built or a script executed belongs in a conversation that isn't incognito.